Accessibility, design and performance problems on a WordPress site can be checked with Claude through a site auditor. As described on its claude.com marketplace listing, the auditor works in a loop: it checks the site, fixes whatever turns up and repeats the check until everything passes. That auditor is a component of the plugin named Build with WordPress.